**Skills vs. plugins in Claude Cowork: same thing?**

They are different, and one can contain the other. A skill packages a specific workflow so that anyone on your team can run it and get the same quality result. A plugin is a larger unit: it bundles several skills and connectors into one installable package built around a job. So in Claude Cowork, if you want to capture how one process is done, such as drafting a board memo, that's a skill. When several skills plus connectors need to be installed together for a job, that's a plugin.